Repeated failures to fetch an issuer's JWKS cause Anthropic's poller to pause polling for that issuer. Recovery starts with fixing the upstream JWKS endpoint, followed by a POST to the issuer update endpoint carrying `jwks_polling_disabled: false`. Use a Console session for that request if the issuer backs a rule whose scope is anything besides `workspace:developer` or `workspace:inference`, because OAuth callers are barred from sending it then. In the Anthropic Terraform provider, the pause is visible on `anthropic_federation_issuer` as a value in the read-only `jwks_polling_disabled_at` attribute.